Amount thresholds in the business-pulse skill of Anthropic's Small Business plugin are expressed in the business's own currency. Its `thresholds.md` file points to `../../../shared/currency-and-locale.md` for this rule and explains that "200" means 200 of whatever the business invoices in. The amounts are attention lines, marking what deserves a look, rather than legal ones, and they do not need converting.